The `Condition` blocks of an AWS KMS key policy decide which workspaces on Claude Platform on AWS can use a customer-managed encryption key (CMEK). They support three scopes:

1. All workspaces in the AWS account.
2. Listed workspaces only, applied to encryption and decryption.
3. Listed workspaces only, applied to every call, `kms:DescribeKey` among them.

Anthropic's sample policy is written for the second scope. Whenever a scope involves a list, that list has to contain each workspace that already has the key attached.